**Q: Why won't quote-build just optimise the schedule? It already has the export.**

The quote-build skill in the Claude for Manufacturing plugin excludes that task deliberately. It says that producing an optimal shop schedule is a constraint-optimisation problem, and it claims that a language model asked to do this "will return a plausible-looking answer that quietly violates constraints." The skill judges such an answer to be worse than returning nothing, because it looks authoritative. For that reason it limits Claude to a load check with visible reasoning: the work the job adds, what is already committed on the relevant work centres, and where the job does not fit.